A workload moving from the Claude API to Claude Platform on AWS keeps the same documented rate limits, the maximum number of requests per defined period of time. The team should expect billing to be handled differently and limits to be managed differently. It also has to plan without a feature that is unavailable on Claude Platform on AWS: fast mode.